Working alone on a research assistant for a local history society, Mbali has only evenings to code. Her to-do list includes deciding which other model to try when a request to the Claude API is declined, and writing the code that sends the request again. She would like to avoid both jobs.

The `"default"` mode of the Claude API's `fallbacks` parameter covers them. It lets the API pick the fallback model, the model used for a retry after a refusal, so developers don't have to choose models or write retry logic. The API makes the choice by applying the model Anthropic recommends for the refusal's category.

Mbali sets `fallbacks` to `"default"` and includes the `server-side-fallback-2026-07-01` header, which this mode needs. Anthropic announced the mode in beta on July 24, 2026. One limit remains for her app: where a refusal category has no recommended fallback, the refusal stands.